Answer when the event arrives: that is the client's duty for certain tool calls once async tools (beta, select models) are on in a Claude Managed Agents session, and meeting it can mean revising a client written earlier. The duty applies to each call that needs a result or a confirmation from your application or, where a self-hosted sandbox is in use, from your worker. For as long as that need lasts, the call is said to "wait on you".